**Why would a law clinic want software to handle the start of research at all?**

The `research-start` skill in Anthropic's legal-clinic plugin states its reasoning directly. It calls legal research essential to clinical education, but it argues that the initial phase is often the most time-consuming and least educational part. That phase means figuring out what to research, finding the right statute and understanding the framework. According to the skill, students spend hours finding the starting point before they can do the actual research.

So the skill supplies that starting point, with a firm limit on its status: "None of it is verified. None of it is authoritative. All of it is a lead for the student to run down."